"Streaming structured outputs" is a page of Anthropic's Claude API guidance that describes only models later than Claude 5.5. The same limit applies to the note on citations with web search in the "Structured outputs" page. Neither one describes Claude Mythos Preview or a model with a version number of 5.5 or lower, such as Claude Haiku 5.5.